Cross-team threads at a media company have filled up with elaborate HTML dashboards made by Claude, where a short table would have done. The Claude Enterprise admin wants fewer of them but doesn't want to ban dashboards outright.

Organization instructions, the standing guidance an admin adds to every Claude conversation in the organization, handle this. She instructs Claude to confirm with the user before generating a token-intensive format such as an HTML dashboard. That adds a lightweight check and leaves the capability in place for people who need it.

She uses the same instructions for two more consumption habits. She references the team wiki and usage guidelines, which Claude surfaces when relevant. She also states which model is the default and which workflows need a different one, complementing user education without requiring everyone to learn it up front.